**Giving an agent an open-source repository**

Mateo wants a Managed Agents session to work on an open-source library hosted on GitHub. He has been generating an access token for the purpose even though anyone can read the code.

Version 1.70.0 (2026-09-10) of the Anthropic Ruby SDK removed that chore by supporting the mounting of public GitHub repositories without an `authorization_token` in Managed Agents sessions. Mateo upgrades and leaves `authorization_token` out when he mounts the repository. The change named public repositories only.

Upgrading to 1.70.0 brings more. It added auto mode tool permissions for Managed Agents and the `content_too_large` error code for the web_fetch tool, which his error handling can check for. For user profiles, it added the `user-profiles-2026-09-04` beta value and `external_user_details`.